# The development flag for Claude Code channels

Channels are MCP servers that push events such as webhooks and chat messages into a Claude Code session. During the research preview, a channel registers only if it is on the approved allowlist, and a channel you write yourself is not on that list. The flag `--dangerously-load-development-channels` lets developers build and test anyway: after a confirmation prompt, it bypasses the allowlist for the specific entries named.

An entry takes one of two forms, depending on whether the channel is packaged as a plugin:

```bash
# A plugin under development
claude --dangerously-load-development-channels plugin:yourplugin@yourmarketplace

# A bare .mcp.json server with no plugin wrapper yet
claude --dangerously-load-development-channels server:webhook
```

Three limits define how far the flag reaches.

The first concerns the kind of session. Claude Code has to display the confirmation prompt, so the session must be interactive. In non-interactive mode with `-p`, or through the Agent SDK, the flag is ignored and the channel never registers.

The second concerns which channels are covered. The bypass is granted entry by entry. If the same command also uses `--channels`, the entries listed there gain no bypass.

The third concerns which check is skipped. The allowlist is the only one. The `channelsEnabled` organization policy stays in force, and Team and Enterprise organizations must still enable channels explicitly.

The flag is a tool for local development of your own channel. Do not use it to run channels from untrusted sources.